**The clone is found, yet startup still drags**

A build engineer at a mapping company supplied a ready-made copy of the monorepo to his Claude Code self-hosted runners, the processes that run cloud sessions inside the company network (public beta on Team and Enterprise plans). The debug log shows `Prefetched repo found at`, so the pre-warmed clone is being picked up. Even so, sessions on long-lived branches take a long time to begin.

The next thing to check is whether the clone is shallow. With a shallow clone, a session on a branch that forked before the clone's oldest commit downloads that branch's whole history. With a full clone, each session downloads only the commits that the clone lacks. He rebuilds the clone without `--depth`; using `--single-branch` or leaving it off are both fine.